**Q: My uninstall failed with `"formatter" was not uninstalled:` followed by a settings file name. Did I lose the plugin's data halfway through?**

No. When the failure line from `claude plugin uninstall` continues with that text and names a settings file, Claude Code was unable to confirm that the scope's settings had stopped switching the plugin on. In that situation the plugin remains installed, and everything it saved stays with it.

A script can detect the case by running with `--json`, where the result carries `failureCode: "settings_still_on"`. This settings check requires Claude Code v2.1.282 or later.